Two colleagues at a logistics firm want their automation to act under its own identity in the firm's Anthropic organization, but neither uses GitHub Actions. One maintains GitLab pipelines; the other runs HCP Terraform. The Anthropic Terraform provider's repository, anthropics/terraform-provider-anthropic, has an organization example for each of them.

`federated-ci-gitlab`, at `examples/organization/federated-ci-gitlab/`, creates a workspace and a service account that GitLab pipelines can act as. `federated-ci-hcp-terraform`, at `examples/organization/federated-ci-hcp-terraform/`, creates a workspace and a service account for HCP Terraform runs on a self-hosted agent. The self-hosted agent is part of that example's stated scope, so the second colleague checks that his runs use one.

Both examples mirror `federated-ci`, the GitHub Actions version, and both require an `org:admin` profile as the credential. Among the organization examples, only `quickstart` also lists an Admin API key.